`Client::from_env()` in the Rust SDK picks up the webhook signing secret for Claude Managed Agents (beta) from the `ANTHROPIC_WEBHOOK_SIGNING_KEY` environment variable. The signing secret is the value used to check that a delivery's signature is valid. A client built this way passes no secret at verification time; `verify` receives only the raw body and the headers.

```rust
// client was created with Client::from_env()
let event = client.beta().webhooks().verify(&body, &headers)?;
```